When her client project ended, a consultant removed the client's LLM gateway configuration from Claude Code. An LLM gateway is a proxy an organization runs between Claude Code and the model provider. Since then Claude Code has asked her to log in again and again, and she has drafted a message blaming the client's gateway team.

The gateway is probably not at fault. When Claude Code prompts for login repeatedly after gateway configuration has been removed, the cause is usually credential storage. She should treat it as a Claude Code authentication error and look at how her credentials are being stored before she goes back to gateway troubleshooting.